`response.content` holds the content blocks of a Messages API response in the Python SDK, and each block carries a `type`. With Claude Opus 5.6 (`claude-opus-5-6`), `thinking` blocks can appear ahead of the `text` blocks, so position doesn't tell the code where the answer is. Loop over the blocks and select by type:

```python
for block in response.content:
    if block.type == "text":
        print(block.text)
```

This prints the text blocks and skips any thinking blocks.